**Pattern search or plain-language search over a tool catalog**

Searching a large tool catalog through the Claude API can work in one of two ways on Claude 4.5 and later models: Claude either constructs regex patterns or writes natural language queries. The entry placed in the `tools` array decides which. For natural language, the entry is the BM25 variant of the tool search tool:

```json
{"type": "tool_search_tool_bm25_20251119", "name": "tool_search_tool_bm25"}
```

For patterns, it is the regex variant:

```json
{"type": "tool_search_tool_regex_20251119", "name": "tool_search_tool_regex"}
```

Only the `type` string carries the `20251119` suffix.